**Q: I've written a little utility that lives on my laptop, and I'd love for Claude to be able to use it. What kind of MCP server would that be?**

That calls for a local MCP server. In the Model Context Protocol (MCP), the open standard that Anthropic created for connecting AI applications to tools and data, a local server is one that runs on the user's own device. Its use cases are desktop integrations and local tools, which describes your utility. The alternative, a remote MCP server, is hosted on the internet and is aimed at web services and cloud applications. Your local server would expose what the utility does to Claude as tools, resources or prompts.